After Priyanka had Claude build a helper for writing sales call recaps, three teammates asked for it. She has been emailing them chunks of its instructions to paste into their own chats, and her manager now wants the whole company to have it.

Her helper is a plugin, a package of skills, commands, and connectors made with **Create with Claude**, and plugins have sharing built in on Team and Enterprise plans. Priyanka opens the plugin from the your plugins page (claude.ai/customize/plugins/yours) and shares it from the plugin's page. She has two scopes to choose from: specific people, which suits the three teammates, or the whole organization, which means publishing it to the organization's library. Both options require a Team or Enterprise plan.